**`BetaAutoResumeMiddleware` and the tool runner**

`BetaAutoResumeMiddleware` is client middleware in the Anthropic Python SDK for resuming a turn automatically, and it has limits. When it is on the client, the tool runner returned by `client.beta.messages.tool_runner()` gains an extra stopping condition: it stops at a `pause_turn` that reached the middleware's limits. In the ordinary case, the runner answers `pause_turn` by sending the turn back unchanged so the server can resume it.